Getting cited answers from a local PDF with the Claude API's Python SDK starts with reading the file's bytes, encoding them with `base64.standard_b64encode`, and decoding the result to a string. That string becomes `data` in the document, and the question comes afterward as text. Because the data is encoded, the `source` type is `base64`:

```python
import base64
import pathlib

import anthropic

client = anthropic.Anthropic()
pdf_base64 = base64.standard_b64encode(
    pathlib.Path("/path/to/document.pdf").read_bytes()
).decode()

content = [
    {
        "type": "document",
        "source": {"type": "base64", "media_type": "application/pdf", "data": pdf_base64},
        "citations": {"enabled": True},
    },
    {"type": "text", "text": "Summarize this document."},
]
response = client.messages.create(
    model="claude-opus-5-6",
    max_tokens=1024,
    messages=[{"role": "user", "content": content}],
)
```